**Q: I keep seeing `AgentToolContext` in the self-hosted Managed Agents samples. What is it for, and do I always need to create one?**

`AgentToolContext` is the execution context for tool calls in the Python, TypeScript and Go SDK helpers for self-hosted sandboxes, part of the Managed Agents beta. It defines the working directory and the path policy, meaning which directories the file tools can reach or write to. It can also download the session's skills.

Whether you create it depends on the helper. `EnvironmentWorker`, which handles polling, setup and tool runs end to end, manages the context automatically. If you use the session tool runner, `client.beta.sessions.events.tool_runner()` in Python, you set up the context yourself in order to build the tool list.